**Trimmed my Claude conversation history in my own code. What do I do with thinking blocks in the turns I kept?**

Pick one of two fixes: strip the thinking from those kept turns yourself, or send `"drop_block"`. You need one of them because, on Claude API models with preserved thinking, that thinking fails the prefix check, the test that the content before it hasn't changed. Your summary or cut removed the messages it followed.

You don't have to discard the kept turns themselves, since Claude still reads a turn without its thinking. If your requests go through a gateway, choosing `"drop_block"` depends on it allowing `thinking.block_binding` and the `thinking-binding-controls-2026-08-01` beta in the `anthropic-beta` header.